Owner and Primary Owner are the roles you ask for a new connect token on a Claude Enterprise MCP tunnel. In claude.ai, the Owner opens the tunnel's page from **Organization settings > Tunnels** and does three things. They create a token under **Connect tokens**, adding the date because each token needs its own name. They send it through your secrets manager, as it is shown only once. They also leave the old token active, because an install of the tunnel stack disconnects when its token is revoked.